**Which of your profiles have a connection?**

After a customer approves your app, you can look at their user profile to see whether the link took hold. Go to your own User profiles page in the Claude Console and find the profile. The status is shown only to members with the Admin role, so its absence for anyone else says nothing about the link. For a customer connected through Linked billing, the beta Claude Platform OAuth feature, the profile reads **Linked**.